**A scanned page saved as PNG is still a picture**

A photographed whiteboard or a scanned page may look like a document, but if it was uploaded to the Claude Files API as `image/png`, the `document` block is the wrong choice for it. The same holds for `image/jpeg`, `image/gif` and `image/webp` uploads. For visual tasks on any of them, a Messages API request references the stored file through a `source` object inside an `image` block:

```json
{"type": "image", "source": {"type": "file", "file_id": "file_011CPMxVD3fHLUhvTqtsQA5w"}}
```